"Connection failed" appears while a developer at a florist chain links the company's own encryption key for a bouquet-suggestion tool. He reads it as a problem with his office Wi-Fi and reloads the page from a phone hotspot.

In the Claude Console, **Connection failed** means that the check on a customer-managed encryption key (CMEK) did not pass. That one check has three entry points: **Verify** in the Claude Console, **Add** on claude.ai, and the Admin API's validate call. Switching from one to another runs the same check again.

The causes depend on where the key is kept. On AWS KMS they include a wrong `org_uuid` condition, on Google Cloud KMS a wrong organization label, and on Azure Key Vault a wrong organization tag. He should work through the causes for the provider that holds his key.